A "quick reply" toggle sits in the settings of a dating-profile coach. It is supposed to make Claude skip reasoning altogether, but users can also pick the model, and some combinations end in an error screen. Claude Opus 5.5, for instance, launched on September 22, 2026 returning a 400 error for `thinking: {"type": "disabled"}`.

The app can learn this ahead of time from the Models API, which describes each Claude model. On October 5, 2026, it gained `capabilities.thinking.types.disabled`, which reported whether a model accepts `thinking: {type: "disabled"}`, the setting that turns thinking off.

When a user selects a model, the app can call `GET /v1/models/{model_id}`, read that field, and show the toggle only if the model accepts the setting. `GET /v1/models` returns the same field for each model, which suits loading the whole settings screen at once.